`message.stop_reason` tells Ruby code whether a Claude API response was refused: in the Anthropic Ruby SDK its value in that case is the Symbol `:refusal`. A refused response includes structured information in `stop_details`. The standard condition tests both things, first comparing the stop reason with the Symbol and then checking `message.stop_details` before any of its fields is read.

```ruby
if message.stop_reason == :refusal && message.stop_details
  puts "Category: #{message.stop_details.category}"
  puts "Explanation: #{message.stop_details.explanation}"
end
```